Agent Skills are not eligible for zero data retention (ZDR). Skills are packages of instructions, metadata and optional resources that extend Claude, and their data, meaning Skill definitions and execution data, is retained according to Anthropic's standard data retention policy. The status applies to the `/v1/skills` endpoint and to `/v1/messages` when it is used with `skills`.